The next-steps decision tree that closes the legal-clinic `status` skill, in Anthropic's claude-for-legal repository, is a menu of options from which the lawyer picks. It has five default branches: draft the X, escalate, get more facts, watch and wait, and something else. The skill calls these five "a starting point, not a lock-in", and it asks for the options to be customized to the status summary just produced.